**Keeping a long-running sandboxed agent supplied with a valid token**

No restart is needed when a Linked billing customer's access token changes during an agent's run, since the Anthropic SDK picks up each new one from disk. In this Claude Platform OAuth (Beta Service) setup, you write the token once before launch and again immediately after each refresh, with its expiry time given in Unix seconds:

```json
{"type": "oauth_token", "access_token": "sk-ant-oat01-...", "expires_at": 1793635200}
```

The destination shares a configuration directory with the profile, so that `configs` and `credentials` are side by side. Its path is `credentials/customer.json`.